# Interview Practice: Federating AWS Workloads to the Claude API

These prompts test hands-on knowledge of Workload Identity Federation (WIF), where an AWS workload exchanges an OIDC identity token for Claude API access under a federation rule.

**"Write the credential setup for a Python service in an EKS pod, without relying on automatic configuration."**

A strong answer wraps the projected token's path, such as `/var/run/secrets/anthropic.com/token`, in `IdentityTokenFile`:

```python
import os

import anthropic
from anthropic import IdentityTokenFile, WorkloadIdentityCredentials

credentials = WorkloadIdentityCredentials(
    identity_token_provider=IdentityTokenFile(
        os.environ["ANTHROPIC_IDENTITY_TOKEN_FILE"]
    ),
    federation_rule_id=os.environ["ANTHROPIC_FEDERATION_RULE_ID"],
    organization_id=os.environ["ANTHROPIC_ORGANIZATION_ID"],
    service_account_id=os.environ["ANTHROPIC_SERVICE_ACCOUNT_ID"],
    workspace_id=os.environ.get("ANTHROPIC_WORKSPACE_ID"),
)
client = anthropic.Anthropic(credentials=credentials)
```

The candidate should add no refresh loop. The Anthropic Python SDK performs the exchange and the refresh, and the service goes straight to `client.messages.create(...)`.

**"You exchange the pod's token by hand at `https://api.anthropic.com/v1/oauth/token`. How do you recognize success?"**

The response includes `access_token`, whose value starts with `sk-ant-oat01-`, and `expires_in`, a number of seconds.

**"The exchange from the pod is denied. What do you suspect first?"**

The audience comes first, since a projected token whose `aud` does not match the rule is the most frequent cause on the EKS side. The pod needs a token projected with `audience: https://api.anthropic.com`. The default token from IAM roles for service accounts (IRSA) uses `sts.amazonaws.com` and is the wrong one for this exchange.

**"A colleague running EC2 workloads proposes `subject_prefix: "arn:aws:iam::123456789012:role/*"` to save time. How do you respond?"**

The candidate should object. That prefix matches all IAM roles in the account, so any principal that can assume any of them could obtain a federated Anthropic token.